**New to webhooks. How does Anthropic decide whether my server "got" a Claude Managed Agents event?**

It looks at the HTTP status your handler returns. Any `2xx` status acknowledges the delivery, so 200 and 204 work equally well. Every other response is counted against the endpoint.

Failures come in two kinds in the Managed Agents beta. Most, such as a 500, are retried, up to three attempts in total. A `3xx` is handled much more strictly: Anthropic never follows redirects, so the endpoint is disabled right away, on the first attempt, with the reason `auto-disabled: endpoint URL returned a redirect (3xx)`. Make sure the registered URL answers directly and nothing in front of it redirects.